# Design note: MCP servers in SDK sessions over untrusted checkouts

**Context.** Our service starts Claude Code sessions through the SDK in repositories written by other people. SDK sessions never show the workspace trust dialog, so these folders stay untrusted unless someone trusts them by hand. A repository can declare MCP servers in two places, and Claude Code handles them differently.

**Servers in `.mcp.json`.** The SDK's `settingSources` option decides whether these load. If it includes project settings, Claude Code connects the servers with no prompt, regardless of whether they were approved. `claude -p` likewise connects them unprompted in a never-trusted folder. We can't use `claude mcp list` as a check, because it reports such a server as pending even though the session connects it.

**Inline `mcpServers` in subagent frontmatter.** When the subagent comes from the repository or from an `--add-dir` directory, Claude Code doesn't use these servers before the folder is trusted. That applies to SDK and `claude -p` sessions, and also to an interactive session where only a parent folder is trusted, in which case no dialog is offered for them.

**Decision.** We set `settingSources` without project settings. Claude Code then reads neither the project's settings files nor its `.mcp.json`. Developers who reproduce a job from the command line get the equivalent with this flag:

```bash
claude -p "Describe the test layout" --setting-sources user
```

**Follow-up.** For our own settings, we will begin from the starter configurations for common deployment scenarios at https://github.com/anthropics/claude-code/tree/main/examples/settings and adjust them to our needs.